**Starting a `server.json` from a template**

You do not have to write the MCP Registry metadata file for a Model Context Protocol (MCP) server from a blank page. The Registry's official CLI can produce a `server.json` template that already contains some details taken from the project. The result is a starting point, so review it and change whatever needs changing. From inside the project directory, the command that creates it is:

```bash
mcp-publisher init
```

The Registry is currently a preview service.